Which parts of a school-bus routing team's know-how are worth writing down? The team's developer has tried listing them from memory and keeps producing either too much or too little.

For an Agent Skill on Claude Platform (reusable instructions in a `SKILL.md` file), the starting material comes from doing the work first. He opens a conversation with one Claude instance, called Claude A, and solves a real routing report through normal prompting, with no Skill loaded. Along the way he naturally supplies context, states preferences and explains procedure: what a stop record contains, how the district wants late buses listed, which steps come in which order. He pays attention to whatever he provides repeatedly. Once the task is finished, he picks out the context that would be useful for similar future tasks, and that reusable pattern becomes the content of the Skill.